**Does last month's crash still count?**

Kwame, a backend developer, had one launch crash last month, then weeks of normal use, then another crash today. He has heard that two failures leave Claude Code stuck in its classic renderer and wonders if he has reached that limit.

He hasn't. For fullscreen rendering, the research preview display mode of the Claude Code CLI, a successful fullscreen start resets the count of failed starts. Claude Code also counts per version, so a failure on an earlier Claude Code version doesn't add to the tally on the current one.

Only certain sessions count at all: those that started fullscreen because the `tui` setting says so, because the user accepted the startup dialog, or because Claude Code starts the user in fullscreen by default. A session launched with `CLAUDE_CODE_NO_FLICKER=1` isn't counted.